Halfway through a long refactor, Amara sees Claude Code heading toward a command she does not want run, and she would like to block it without waiting for the task to end. The `/permissions` dialog can be opened while Claude is still working. When she adds or removes a rule there, Claude Code applies the change beginning with Claude's next tool call, within the same turn. A deny rule she adds now will therefore be in force for the calls still to come in this refactor.

Her version of Claude Code decides whether this works. Before v2.1.234, Claude Code queued the `/permissions` command until the current turn finished, so on those older versions the dialog could not change rules in the middle of a turn.